**Same prompt, two measures**

Tokens and time are the figures to collect when following Anthropic's approach to weighing Claude's effort settings against each other. A developer writes a single prompt, submits it once per level without skipping any, and looks at how the token and time numbers differ. Claude Platform's thinking examples present this procedure as "Comparing effort levels," where the two measures are the basis of the comparison.